# Worked example: adding an organization's plugin library from claude.ai to Claude Code

Priya runs Claude Code v2.1.273 or later, the minimum for this feature, in terminal sessions where plugins sync from her claude.ai account. Under those conditions claude.ai can list plugin marketplaces (catalogs of plugins) for her, such as her organization's plugin library and her own claude.ai uploads. She adds one by name rather than by a source such as a URL or path.

She starts in her shell by listing what is available:

```bash
claude plugin marketplace list
```

The marketplaces from claude.ai appear in a `From claude.ai:` section. She passes the name shown there along with the `--claudeai` flag:

```bash
claude plugin marketplace add --claudeai claudeai-organization-library
```

Inside a session she could have run `/plugin`, opened the **Marketplaces** tab and selected the marketplace there instead.

On claude.ai the marketplace is listed as "Organization library". Claude Code derives a local name from that listing and starts it with `claudeai-`, which gives `claudeai-organization-library`. Installs use the local name:

```bash
claude plugin install <plugin>@claudeai-organization-library
```

Suppose the same `From claude.ai:` section also shows a git-based marketplace shared through claude.ai, with a source printed for it. Priya adds that one by the printed source, using a plain `claude plugin marketplace add`, and leaves `--claudeai` off.

Later she signs in to a different claude.ai organization. The organization library stays configured but shows no plugins, while the plugins she already installed from it keep loading. Signing out has the same effect.